A significant deficiency is one of the control deficiency classifications in the audit-support skill of Anthropic's finance plugin, which supports SOX 404 compliance. The skill defines it as "A deficiency, or combination of deficiencies, that is less severe than a material weakness yet important enough to merit attention by those charged with governance." It also notes that "significance" and "materiality" are context-specific concepts ultimately assessed by auditors.